Two runs of the same tool-using coding agent can read very differently. In one, Claude starts working at once and closes with a brief confirmation. In the other, it describes its approach first, comments its code more fully and ends with a detailed account of the changes. The first style is what lower effort tends to give, and the second is what higher effort might give, on models that support the setting (Claude Opus 4.8 and Claude Sonnet 5.5 among them). Effort is Claude's token-spending control, set through `output_config.effort` in the Messages API.